**Routine renewal or exposed credential?**

Two tickets land on the developer of a land survey report drafter. One surveying firm merely needs a new access token. The other firm's access token showed up in a screen recording posted to a public forum. Neither firm approved `offline_access`, so neither connection has a refresh token.

Both firms pay for their Claude requests through Linked billing, a feature of Claude Platform OAuth, which is in beta. Their connections are active, yet the tickets need different handling.

For the first firm, the developer leaves the connection linked and sends the firm to approve again with the same `scope`. That approval yields a new access token.

For the second firm, the developer unlinks before asking for the approval. Approving again does not revoke the exposed token, whereas unlinking makes the connection's OAuth tokens stop working.